Tomás, a freelance developer maintaining a recipe app, has to add a column to a table that the live app reads all day. He wants to see the change applied somewhere safe before it becomes permanent.

The Neon connector for Claude supports this order of work. It can apply a migration, which is a change to the database structure, on a temporary branch first and commit it afterwards. Because the change lands on the temporary branch before it is committed, Tomás gets a point at which to look at the result before the change is final. He asks for the migration in plain language through Claude, checks it, and then has it committed; the connector's tool list includes complete_database_migration. As with every action through this connector, the marketplace listing advises reviewing and authorizing before execution.